Whenever timetables change, a regional bus operator's agent compares every route's new schedule with its stop signage, one route after another. The job drags on for hours, and nobody can tell how far along it is.

Dynamic workflows in Claude Managed Agents (beta) are intended for this shape of job: work with many pieces, parallel work, or a long task that should finish sooner. The agent writes a program that runs many agents in phases, and the server executes it in the background as a workflow run. The developer follows the run by its phases and can read each of its threads.

Setup has two parts. Set `multiagent` to `{"type": "multiagent_20261001", "workflows": {"type": "enabled"}}`, then state in the `system` prompt that checking many routes calls for a run. The agent starts the run itself, as no API call does. A session budget is needed, because every agent in a run uses tokens.